Kaveh Perera wrote a mod for Claude Code, and one of its hooks sometimes doesn't fire. He suspects another installed plugin is getting there first, but he has no way to tell which one or on which event.

Claude Code 2.1.304 added a transcript line for this case. When a plugin that runs first skips one of the user's mod's hooks, the transcript shows a line naming the event and the plugin. Kaveh can read the transcript to find the plugin responsible. He should not look to validation output for a forecast, though. The same release removed the notes from this command that predicted where a mod's hooks would run:

```
claude plugin validate
```